**Sending feedback back in one piece**

Lucía, a backend engineer at a delivery company, has several reactions to a plan from Claude. She prefers one of the offered choices, wants a field in the data layout changed, and disagrees with a single line. Retyping all of that into chat would be slow.

Her plan came from the html-plan community plugin, so she can answer on the HTML page itself. The page lets her pick options, edit a schema (the description of how data is structured), and comment on any claim or line in the plan's tree.

Once she has made her choice, her edit and her comment, she presses **Respond**. That gives her one answer. The last step is hers: she pastes that answer back to Claude.